The Abacum plugin for Claude, which connects Claude to the Abacum business planning platform, includes five planning and analysis tools on its marketplace listing:

- `abacum_get_models`
- `abacum_get_model_logic`
- `abacum_get_scenarios`
- `abacum_get_variables`
- `abacum_get_variance_analysis`

Its listing also shows three tools whose names refer to spaces:

- `abacum_list_spaces`
- `abacum_list_space_tables`
- `abacum_get_space_table`

These eight are part of the plugin's 24 listed tools.